Each week, a development associate at a public radio station downloaded files from Google Drive, copied threads out of Slack, and pasted them all into Claude before asking a question. He suspected there was a less tedious way.

Claude connectors fit this need. A connector links Claude to another system, such as Google Drive, Gmail, Microsoft 365 or Slack, and a CRM can be linked through a custom connector; others are available too. With a connector in place, Claude reads from that system when it is relevant to what the person asks, so the copying step goes away. Connectors can also let Claude take actions in the system, but only if the organization allows them. On the station's Team or Enterprise plan, Owners decide which connectors are available, so he should ask an Owner to make the Drive and Slack connectors available.